# Decision guide: which Delete Session request fits your platform?

The beta Delete Session endpoint permanently removes a Managed Agents session. Anthropic's curl examples for the Claude API, Claude Platform on AWS and Google Cloud (Anthropic managed) all use `-X DELETE` with `anthropic-version: 2026-10-21` and `anthropic-beta: managed-agents-2026-04-01`. They differ in URL, credentials and where the workspace ID goes.

**If you call the Claude API directly**, send the request to `api.anthropic.com` with your API key as a bearer token:

```bash
curl https://api.anthropic.com/v1/sessions/$SESSION_ID \
    -X DELETE \
    -H 'anthropic-version: 2026-10-21' \
    -H 'anthropic-beta: managed-agents-2026-04-01' \
    -H "Authorization: Bearer $ANTHROPIC_API_KEY"
```

**If you work on Claude Platform on AWS**, use the regional URL and AWS SigV4 request signing:

- URL: `https://aws-external-anthropic.$AWS_REGION.api.aws/v1/sessions/$SESSION_ID`
- Signing option: `--aws-sigv4 "aws:amz:$AWS_REGION:aws-external-anthropic"`
- Key pair: `--user "$AWS_ACCESS_KEY_ID:$AWS_SECRET_ACCESS_KEY"`
- Session token header: `x-amz-security-token: $AWS_SESSION_TOKEN`
- Workspace header: `anthropic-workspace-id: $ANTHROPIC_AWS_WORKSPACE_ID`

**If you work on Google Cloud (Anthropic managed)**, build the project and workspace into the address and get a token from `gcloud`:

- URL: `https://claude.googleapis.com/v1/projects/$ANTHROPIC_GOOGLE_CLOUD_PROJECT/locations/global/workspaces/$ANTHROPIC_GOOGLE_CLOUD_WORKSPACE_ID/invoke/v1/sessions/$SESSION_ID`
- Credential header: `Authorization: Bearer $(gcloud auth application-default print-access-token)`

| Platform | Credential in the example | Workspace ID in the example |
|---|---|---|
| Claude API | API key as bearer token | not sent |
| Claude Platform on AWS | SigV4 signature and session token | header |
| Google Cloud (Anthropic managed) | `gcloud` access token as bearer token | URL path |

All three URLs end in `/v1/sessions/$SESSION_ID`.